Each book that a publishing house acquires becomes a new allowed choice for labeling Claude projects. After many acquisitions, the automation that registers titles stops working: adding the latest novel returns status `400`.

The automation adds values to a tag key's list through the Admin API for project tags (beta, header `ce-project-tags-2026-10-09`). The value in `error.details.error_code` is `too_many_listed_tag_values`, which means that the list has reached its limit on active values. The title's spelling isn't the problem.

Room comes from archiving. An owner can archive values in claude.ai, such as titles that the house no longer works on, and the automation can then add the new one. The owner should choose with some care: on a key that takes only listed values, an archived value is refused with `tag_value_not_on_list` until an owner restores it.